Resending a declined request from inside the application, after Claude Opus 5.6 returns `stop_reason: "refusal"` on the Messages API, can be done with hand-written retry logic or with the SDK middleware. The permitted retry targets are `claude-opus-4-8`, `claude-opus-5`, and `claude-opus-5-5`, and those are the models to which fallback credit (beta) applies. This approach is named client-side fallback, as opposed to the beta server-side fallback.